**Picking the log record for an alert**

Deshawn, on call for an agency's desktop tools, wants an alert when requests from the Office add-ins start failing. His traces are switched off, so he assumed he had nothing to alert on.

His Claude for M365 OpenTelemetry collector is delivered by an administrator-managed settings document (as in Claude for Government), so log records reach `{your_url}/v1/logs`:

| Record | Sent for |
| - | - |
| `office_agent.user_prompt` | Each prompt, when its turn ends |
| `office_agent.api_request` | Each completed model call |
| `office_agent.api_error` | Each model call that is refused, fails, is cut off, or that the user stops |
| `office_agent.tool_result` | Each tool call recorded as an `agent.tool_execution` span, traces on or off |

Each carries `event.name`, `duration_ms`, and the attributes of the span it reports, minus tool output and reply text. Deshawn can alert on `office_agent.api_error`, allowing for user stops being counted there.